**Returning auto mode to its defaults in Claude Code**

Someone who has changed Claude Code's auto-mode configuration and wants the defaults back gained a dedicated command on July 17, 2026, in version 2.1.212. The reset asked for confirmation before proceeding unless the `--yes` flag was supplied. The command that does this is `claude auto-mode reset`, shown here in its no-prompt form:

```bash
claude auto-mode reset --yes
```